If a Claude model's price depends on the context window, the speed or the inference geography, a per-token rate worked out from analytics reports has to be split along those lines. The Usage and Cost Analytics API from Anthropic offers a dimension for each: `context_window`, `speed` and `inference_geo`. They are added only where they change the price. Two other dimensions, `model` and `service_tier`, are always part of the calculation. Whatever set applies is passed through `group_by[]` to `GET /v1/organizations/analytics/cost` and to `GET /v1/organizations/analytics/usage` alike, before amounts are divided by token counts.